Write failures for Safety Correspondence (Safety Cases, Safety Notices, and your Safety Case Responses) are handled in Enterprise Frontier Safeguards (EFS, in beta) the same way as write failures for Transcripts, the readable prompt and response copies. For as long as Anthropic can't write to the bucket, you don't receive Transcripts or Safety Cases there. On Claude Platform and on Claude Platform on AWS, a failure limited to that storage doesn't block requests.